Before any fix is attempted for broken `thinking` blocks on a preserved-thinking model like Claude Haiku 5.5, some groundwork comes first, and it needs the user. Capturing real Claude API request bodies, choosing a test slice and running live replays all require the user's involvement or approval, and only the user knows which edits are deliberate. The groundwork settles three items that open a preserved-thinking migration: the scope, a quality bar and a baseline.